**How to run a weekly AI policy sweep**

Sweep mode in the policy-monitor skill of the AI Governance plugin (`ai-governance-legal`) scans saved work for places where the AI policy has fallen behind practice. These steps keep it running.

1. **Save outputs to the configured folder.** The sweep finds AI impact assessments (AIAs) and triage results only if they are there, and the skill does not enforce saving. A decision that lives in email, in Slack or in an informal conversation is invisible to it, because it reads only structured outputs in that folder.

2. **Create the reminder yourself.** The plugin does not bundle the scheduled-tasks integration that scheduled execution requires. Set a recurring weekly reminder in your own scheduler.

3. **Run the command with no argument.**

```
/ai-governance-legal:policy-monitor
```

4. **Read and acknowledge the results.** Two fields in `## Outputs`, Last policy sweep and `gaps_found`, record the sweep. They are updated only after a human has acknowledged what the sweep found.

5. **Choose from the decision tree.** The skill ends with next steps built from five default branches: draft the X, escalate, get more facts, watch and wait, something else. Claude is told to tailor them to what the run just produced, since the defaults are "a starting point, not a lock-in." The choice belongs to the lawyer.

If nothing has been saved yet, direct query mode remains available. It takes a description of a proposed AI practice as the command's argument and needs no saved outputs.